Teams that pull usage and cost reports through Anthropic's older routes still have support, and Anthropic's docs show them how to migrate. Those older routes are the Usage and Cost API and the usage and cost report endpoints of the Claude Enterprise Analytics API, both marked legacy on October 29, 2026. The change came with the beta release of the Usage and Cost Analytics API.